A long dump of facts scraped from a website would serve a business owner worse than the interview questions it was supposed to save. So when Claude reads an owner's site during onboarding, it is instructed to present a brief summary first and to store nothing until the owner has seen it. Both requirements, showing before storing and keeping it short, are set by the website-research reference of the smb-onboard skill in Anthropic's Small Business plugin.